To trim request size, the developer of a utility-bill payment agent sometimes strips every page capture out of the conversation before resending it. Claude logs in to a provider's website and clicks through to pay, and on the turns after a strip, the conversation history stops coming from cache.

The agent relies on the browser use tool, and its screenshots are images. On the Claude API, screenshot presence affects the messages cache, and toggling images between present and absent invalidates it.

Prompt caching is organized as a prefix hierarchy, `tools` → `system` → `messages`, where a change invalidates its own level and everything after it. The image toggle lands on the last level, so the loss is the cached conversation. Keeping requests consistent about whether they contain images avoids this trigger. The `cache_control` marker for browser use belongs on the toolset entry itself.